Two TypeScript project files, `./tsconfig.node.json` and `./tsconfig.app.json`, are handed to the parser in the type-aware ESLint setup for the `frontend-scaffold-template` in Anthropic's archived repository anthropics/riv2025-long-horizon-coding-agent-demo. The template's README places them in `parserOptions`, next to a root directory setting:

```js
languageOptions: {
  parserOptions: {
    project: ['./tsconfig.node.json', './tsconfig.app.json'],
    tsconfigRootDir: import.meta.dirname,
  },
},
```

The block containing these options matches `files: ['**/*.{ts,tsx}']`, the `dist` folder is excluded with `globalIgnores(['dist'])`, and everything is wrapped in `export default tseslint.config([...])`.